**Getting Claude Tag's attention back in a channel**

After a flood of messages or a long lull, Claude Tag can stop reading a Slack channel. Bringing it back takes one message that includes `@Claude`. A person's mention gets through in both situations, and reading resumes when Claude has posted its answer. An app or bot can do this too by including the mention in its own message, though not where a bot's reply is blocked, meaning a Slack Connect channel or a channel with **Respond automatically** off.